Dr. Okafor, a historian, has paid for a Claude Pro account under her university email address for a year. An announcement says that the campus will soon require its own login for Claude, and she worries that her personal account is about to vanish.

Her outcome depends on whether the university adds her to its single sign-on (SSO) application. When SSO is enforced on a Claude for Education account, users with existing Free, Pro, or Team accounts under their university email keep access to those accounts if they are added to the SSO application. Once added, Dr. Okafor can use both the Education account and her Pro account, and she can toggle between them.

A colleague left out of the SSO application is in a different position: with "Enforce SSO for Claude.ai" enabled, that colleague cannot access the existing account.